**`error: 'model_not_found'`**

`'model_not_found'` is the `error` value that the Claude Agent SDK for TypeScript reports when the selected model doesn't exist or isn't available. Version 0.3.144 introduced it in two places: assistant messages and `StopFailure` hooks. Before that release, both reported the generic `'invalid_request'` for the same situation.

```ts
if (message.error === 'model_not_found') {
  // the selected model doesn't exist or isn't available
}
```